Every time Kwame tweaks the markdown file that defines his documentation reviewer, he quits Claude Code and relaunches it, assuming definitions are read only at startup.

Most of those restarts are unnecessary. Filesystem-based subagents are agents defined as markdown files, and Claude Code watches `~/.claude/agents/` and `.claude/agents/` for them. It picks up a new or edited agent file within a few seconds, with no restart needed, so Kwame can save, wait briefly and carry on in the same session.

Three situations do call for a restart. Sessions started with `--disable-slash-commands` don't watch these directories. Agent files under added directories (`add_dirs` in the Python Agent SDK, `additionalDirectories` in the TypeScript Agent SDK, or the CLI's `--add-dir` or `/add-dir`) are loaded but not watched. And before Claude Code v2.1.329, an `agents` directory created mid-session requires restarting the session.